# Why a loop timer ends in a Claude Code cloud session

In a Claude Code cloud session, a timer does not outlast the container it runs in. Users who start a loop there see this stated in the confirmation, together with an offer of a loop that survives. The command involved is `/loop`, and its confirmations in cloud sessions gained that note on November 6, 2026, in version 2.1.319.